At a print shop, Claude's script requests a custom quote, and the quoting tool waits for an employee to type a price. The shop's screen shows a countdown built from the timestamp in the paused response. Employees answer before it hits zero, yet the script has already failed.

The countdown uses the wrong value. In programmatic tool calling on the Claude API (supported models such as `claude-sonnet-5-6`, code execution tool version `code_execution_20260120` or later), a pending call times out after about 4 minutes and raises a `TimeoutError` inside Claude's code. The clock starts when the code makes the call, before the paused response reaches the client, so the shop has less than the full period.

The container's `expires_at` on that response falls after the timeout and is not the deadline. The shop should return its `tool_result` well inside 4 minutes instead of counting down to `expires_at`.